Eligible for HIPAA readiness, and eligible for zero data retention (ZDR) subject to restrictions on Covered Models: those are the data handling statuses of the Claude feature that reuses prompt prefixes to reduce cost and processing time. One applicable endpoint is named for them, `/v1/messages`. The feature is prompt caching, and anyone relying on its ZDR eligibility should account for the restrictions that apply when the model in use is a Covered Model.